**Is there any legitimate reason to grade my Claude coding agent's transcript, or should I ignore it completely?**

There is one use: process guardrails. Questions such as "did it ask before deleting?" or "did it avoid leaking the secret?" concern how the agent behaved along the way, so the transcript is where you check them. Beyond that, grading whether the agent said the right things is the weakest signal you can collect. The main grade should come from programmatic checks on the end state, meaning what the run left in its disposable workspace.

Some qualities escape those checks: readability, minimality and the PR description. Reserve a model judge for these taste dimensions.